Reveal Tunnel Token, the deprecated Claude Admin API endpoint at `POST /v1/organizations/tunnels/{tunnel_id}/reveal_token`, returns the same connection token on repeated calls for an MCP tunnel. The value stays the same until the tunnel's token is rotated. The endpoint is superseded by `/v1/tunnels` on the Claude API and will be removed after a migration window.